Transcripts from sessions in Claude Managed Agents (beta) remain in place until someone deletes them, because a session is a stateful resource. A team that attaches skills, meaning reusable filesystem-based expertise, to its agents is using a feature that is not eligible for zero data retention, abbreviated ZDR. Only self-hosted Managed Agents under Legacy ZDR fall outside that rule.